A developer building a release-notes bot in Ruby sends the agent a request, then starts listening for its reply. The first part of the answer never appears.

The cause is the order of the calls. Claude Managed Agents delivers session events over server-sent events (SSE), and a stream only carries events that occur after it opens. Anything the agent did between the send and the connection is missing from it. With the Ruby SDK's `client.beta` namespace, open the stream first and send the `user.message` second:

```ruby
stream = client.beta.sessions.events.stream_events(session.id)

client.beta.sessions.events.send_(
  session.id,
  events: [{
    type: "user.message",
    content: [{type: "text", text: "Draft release notes from the changelog"}]
  }]
)

stream.each do |event|
  puts event.type
end
```

The method is `send_` with a trailing underscore, a name chosen to avoid shadowing `Kernel#send`.